In one paragraph they are "routes", in the next "climbs", and later "lines". A climbing gym's software developer notices this drift in the instructions Claude uses to publish wall resets. The only example says "format entries nicely", and the procedure is a single long paragraph.

Anthropic's checklist for an Agent Skill, a `SKILL.md` file with supporting resources, has a writing item for each problem. Terminology should be consistent throughout. Examples should be concrete, not abstract. Workflows should have clear steps.

A rewrite that meets all three:

```markdown
## Publish a wall reset
1. Read the setter's list of routes.
2. Write one entry per route.
3. Sort the routes by grade.

Example entry: "Blue Crimp, 6a, north wall"
```

The word "route" is now the only term for the concept. The sample entry shows an actual result, and the numbered list gives the order of work.